Fitting a 1920x1080 screen into the limits of Claude models older than Claude Opus 4.7 (1,568 px long edge, 1.15 MP) takes a factor of about 0.745, giving 1429x804. The pixel total is the tighter constraint there; the long edge alone would permit about 0.817. A Python computer use application applies the factor in both directions, where `capture_and_resize` and `perform_click` are its own functions:

```python
import math

width, height = 1920, 1080
scale = min(1.0, 1568 / max(width, height),
            math.sqrt(1_150_000 / (width * height)))

screenshot = capture_and_resize(int(width * scale), int(height * scale))

def execute_click(x, y):
    perform_click(x / scale, y / scale)
```

Wrapped in a function, the `min` expression, which never exceeds 1.0, is the `get_scale_factor` helper.